**The `roles[]` filter of List Users (Claude API)**

`roles[]` is an optional array-of-strings query parameter of List Users, the Claude API endpoint `GET /v1/organizations/users`. It keeps only the users whose `role` equals one of the supplied values. The parameter can be repeated, and the values are OR'ed together, so matching any one of them is enough. Which values are accepted depends on the organization type. In a Console or API organization, this request returns admins and developers:

```bash
curl -g "https://api.anthropic.com/v1/organizations/users?roles[]=admin&roles[]=developer" \
    -H 'anthropic-version: 2026-10-21' \
    -H "Authorization: Bearer $ANTHROPIC_API_KEY"
```